One user profile per end customer is the rule on Claude Platform. A company counts as a single end customer, so its one ID goes on every request made for anyone who works there, and workspaces don't get user profiles created for them. The user profile belongs to your organization as a whole, which makes its ID usable through any workspace in that organization. The exception is a workspace that has a different user profile attached, and that attachment can be neither replaced nor removed.